The elapsed-time technique for Claude agents on the Claude Platform consists of two changes applied as a pair. One is a statement that time matters, placed in the first `user` message or in the system prompt. The other is the elapsed time, shown to the agent on every request. Together they make the agent finish sooner and cost less. Quality can drop as a result, so compare scores on your own tasks with and without the pair before you adopt it.